**Q: I'm connecting Claude to a vendor's API that returns far more data than I need. I can't change their endpoints, so I assume I just have to accept the context cost?**

No, the vendor's API can stay as it is and you can still use less context. Programmatic Tool Calling (PTC) on the Claude API helps with third-party APIs and tools that you cannot modify directly. Claude writes code that is invoked in the Code Execution environment, and that code calls the tools and can discard irrelevant data before it enters the model's context window.

The Claude Cookbook PTC tutorial (November 24, 2025) demonstrates this with a mock third-party expense API whose records carry extensive metadata, such as receipt URLs, approval chains and merchant details.